# How to turn on spell checking in the Claude Code prompt input

Claude Code can underline misspelled words in the prompt input, the box where you write to Claude in an interactive session. The feature is off by default and relies on a spell-checking program that you install yourself.

**1. Install a checker.** Claude Code works with aspell, hunspell, or ispell, and the program has to be on your `PATH`. It looks for them in that order and runs the first one it finds. This holds on every platform, and a `.cmd` shim that a package manager installs on Windows counts as well.

**2. Confirm that your terminal can find it.** Run the command that matches the program you installed:

```bash
aspell --version
hunspell --version
ispell -v
```

**3. Enable the setting.** Add `spellcheck` to your user settings file, `~/.claude/settings.json`, so that it applies in every project you open:

```json
{
  "spellcheck": { "enabled": true }
}
```

**4. Test it.** Type a misspelled word and then a space. The space matters, because Claude Code leaves the word you are still typing alone until you move past it. Underlines appear when you pause, on words that the checker's dictionary doesn't know.

Run the test in the ordinary prompt input. Claude Code checks nothing while the box is in shell mode, `Ctrl+R` history search, or voice dictation, and it checks nothing in screen reader mode. Only the text in the input box is examined, so Claude's replies and your files are never checked.

To reverse the change, set `enabled` to `false` in `~/.claude/settings.json`, or remove the `spellcheck` entry from that file.